**Our Binder Gauntlet run is finished and my lead wants to order genes. What do I still have to verify myself?**

The Binder Gauntlet guide in Anthropic's anthropics/life-sciences repository lists five hand checks before anyone orders or expresses a design, or shows it outside the team:

1. Open several design models next to the target structure and confirm the binder sits on the claimed site with a plausible interface.
2. Search every sequence against public databases and your own collections for close matches to known proteins and existing binders of the target.
3. Read the dossier's developability table against your expression system's rules.
4. Read the dossier's "not checked" section against your own diligence list.
5. Confirm the team applied the verdict of the held-out predictor, the one kept out of the design session.